# How to Charter an AI Experiment Team, Following DoorDash's Approach

These steps are drawn from DoorDash co-founder Andy Fang's description, given to Boris Cherny on Office Hours, of how DoorDash was pursuing faster delivery with Claude.

1. **Pick a few teams.** DoorDash was handpicking a couple of teams to go deep on Fang's challenge of getting projects done in 3 to 5x less time.

2. **Declare the goal a blameless stretch.** Fang told teams it was a stretch goal and that they would see whether they could hit it. He wanted maximum effort and maximum learnings about sources of friction and hurdles.

3. **Release the team from its usual confines.** Fang saw this go less well in the beginning: people asked to reimagine their work while still bound by their normal job and all its processes give up pretty quickly.

4. **Provide tokens and a route to escalate.** What worked well was granting a token budget and also asking the team to raise to its cross-functional leadership whatever hinders it outside of just generating code.

5. **Assign a senior sponsor.** DoorDash gives these small teams executive, VP-level sponsorship. Either Fang himself leans in or executives from engineering and adjacent functions do, so that the team feels safe experimenting and has backing to get unblocked.

6. **Bring other functions' leaders along.** In Fang's view, using AI velocity is "not just an engineering problem, it's a whole company problem." Cross-functional leaders need to change the way they work, which can mean accepting a different form of product review or questioning whether product review is needed at all.